`self-hosted-llm-batch-inference` is a skill in the AWS Startups Solution Architecture plugin in the Claude marketplace. It is meant for a startup that lacks a dedicated ML (machine learning) platform team. The workload it addresses is recurring, latency-tolerant offline inference, where results are not needed immediately, for a self-hosted 1B to 8B generative language model running on AWS.